An intake channel in Slack fills up with questions, repeats of earlier questions, and items that belong with someone else. Claude can sort through that flow by replying where it has an answer, marking duplicates, and routing whatever remains. No docs tool, data warehouse, or other external service has to be connected first, because what's in Slack is sufficient. For Team and Enterprise organizations, this is request triage with Claude Tag.